**Briefing: the integration-management skill in claude-for-legal**

*What it is.* The integration-management skill belongs to the corporate-legal plugin, also called the Corporate Counsel plugin, in Anthropic's GitHub repository anthropics/claude-for-legal. It tracks M&A integration after a deal closes and offers four things: a phased workplan, consent tracking, contract assignment at scale and weekly status reports. It is meant for requests such as "post-closing", "consents outstanding", "contract assignment", "integration status" or "what's left on the deal".

*What it covers.* The skill states its rationale in two sentences: "Outside counsel closes the deal. Legal inherits the mess." It calls itself the program management layer for the legal workstream, meaning consents, contract assignments, entity rationalization, IP recordals and obligations under the purchase agreement (PA). It tracks what is done, what is due, what is blocked and what needs a decision. Business integration, IT systems and HR org design are outside its scope.

*What it starts from.* Setup works with whatever deal artifacts are available, such as the purchase agreement, a deal summary or a closing checklist. The skill instructs Claude to read `deal-context.md` from the M&A cold-start (the plugin's setup interview) for the deal code, target, close date and deal lead. If `closing-checklist.yaml` exists, Claude is to inherit its post-close items.

*How work is scheduled.* The close date anchors four workplan phases. The `day_1` phase has a target date of close plus 7 days, `day_30` targets close plus 30 days, `day_90` targets close plus 90 days and `day_180` targets close plus 180 days.

According to the plugin's README, every output is a draft for attorney review and not a legal conclusion.